**Q: With `computer_toolset_20260801`, Claude sends several actions in one turn. How do I get each group to finish with a look at the screen?**

Ask for it in the system prompt. A turn containing several computer use `tool_use` blocks is called a batch action, and if you want every batch to close with a screenshot, a sentence like this one expresses it:

```text
End each group of actions with a screenshot so you can verify the result before continuing.
```

There is also an application-side option. When a batch arrives without a final `screenshot` call, your code can attach a screenshot as an extra `image` block on the batch's last result. Claude then receives the current state of the screen without needing another round trip to request it.